A developer comparing Zoom's official Team Chat sample apps will find that ten of them, all written in Node.js, have been analyzed in one place, with their recurring patterns and best practices pulled out. That analysis ships with the Zoom plugin for Claude, which sits in the `partner-built` folder of Anthropic's knowledge-work-plugins repository on GitHub. Inside the plugin it belongs to the team-chat skill, in the reference file named `samples.md`.